`auto_paging_each` works with `client.files.list` in the Anthropic Ruby SDK. The `list` method lists files in the Claude Files API, and `auto_paging_each` iterates through the listed files across pages of results, so the loop continues past the first page. Like the rest of `client.files`, listing is out of beta, needs no beta header and requires SDK 1.64.0 or later.